A site reliability engineer wants to connect Claude Tag to the monitoring tools his team uses across AWS, Google Cloud and Datadog's AP2 site. The Claude Code 2.1.275 changelog added credential presets that cover these. They belong to access bundles, and an access bundle's Credentials tab in Claude Tag admin settings gained presets for Amazon CloudWatch, CloudWatch Logs, Amazon SNS, Google Cloud Monitoring and Cloud Logging. The same changelog added Datadog presets for four sites: US3, AP1, AP2 and US1-FED. One limit came with the Datadog change: new Datadog connections are limited to Datadog's read and query API routes. A new connection made with the AP2 preset can therefore use only those routes.